A screen of at most 1920×1200 and no password are the two conditions that the Computer Toolset Quickstart from Anthropic places on its VNC server. The command below meets both with a 1280x800 display on port 5900, using `-SecurityTypes None` to switch off the default password prompt and `-localhost` to keep the unprotected server local:

```bash
Xvnc :1 -geometry 1280x800 -depth 24 -SecurityTypes None -localhost -rfbport 5900 &
```

The program being started is TigerVNC's `Xvnc`, which runs as one process with no other components and comes from `apt install tigervnc-standalone-server`.